# Deciding Whether to Run the Sample Size Calculator in the Clinical Trial Protocol Skill

The clinical-trial-protocol skill in Anthropic's `anthropics/life-sciences` GitHub repository includes a script, `scripts/sample_size_calculator.py`. Step 4 of the skill (Clinical Protocol Operations and Statistics) gives Claude rules for when to use it. The deciding factor is the study design. A superiority trial aims to show that the intervention is better than control, and a non-inferiority trial aims to show that it is not worse.

**Does the design come out as non-inferiority in either place?** The design can be named in Section 4 (Study Design) of the protocol or in the user's answer when Claude asks for statistical parameters. If either one says non-inferiority, Claude is told not to run the calculator. The script offers no option for a non-inferiority margin, so it cannot size these trials.

**What happens instead?** Claude takes the same fallback that applies when the script fails. It shows the skill's "If sample size calculation fails" warning with this text as the error message: "The calculator cannot size non-inferiority trials because it takes no non-inferiority margin." The enrollment target then comes from a pattern-based approach, which uses the enrollment numbers of similar trials found in the Step 1 research. A prominent disclaimer must accompany it: "Sample size calculation could not be performed. Enrollment target based on similar trials: [NCT numbers]. Requires biostatistician review and validation."

**Do the two places disagree?** When Section 4 names one design and the user's answer names another, Claude must also tell the user that they differ, so that the user can correct whichever one is wrong. A user who keeps the superiority default has given an answer for this purpose.